# How to write the `get_alerts` tool with the Python MCP SDK

These steps build the alerts tool of the Model Context Protocol (MCP) weather server tutorial, which reads from the National Weather Service (NWS) API. They need Python 3.11 or higher and the Python MCP SDK 2.4.0 or higher.

**1. Register the function.** Decorate an async function with `@mcp.tool(...)`, where `mcp` is your `MCPServer` instance. You can pass a `title` and `annotations`, which are hints that tell a host how the tool behaves. Give the function a docstring.

```python
mcp = MCPServer("weather", version="1.0.0", subscriptions=False)
NWS_API_BASE = "https://api.weather.gov"
WEATHER_TOOL_ANNOTATIONS = ToolAnnotations(
    read_only_hint=True,
    destructive_hint=False,
    idempotent_hint=True,
    open_world_hint=True,
)

@mcp.tool(title="Get Weather Alerts", annotations=WEATHER_TOOL_ANNOTATIONS)
async def get_alerts(
    state: Annotated[str, Field(min_length=2, max_length=2, description="Two-letter US state code (e.g. CA, NY)")],
) -> Annotated[CallToolResult, Alerts]:
    """Get weather alerts for a US state."""
```

**2. Describe and limit the input.** Wrapping the type in `Annotated` with a Pydantic `Field` attaches a description and constraints. Here `state` must be exactly two characters long.

**3. Build the request URL.** Uppercase the code first, so that `ca` becomes `CA`.

```python
    state_code = state.upper()
    url = f"{NWS_API_BASE}/alerts/active/area/{state_code}"
```

**4. Format the text.** After parsing the response into `alerts`, an instance of the Pydantic model `Alerts` that holds a list of alerts, join the entries with `\n---\n`. The helper `format_alert` turns one alert into lines of text. A state with nothing active is a normal outcome: the list stays empty and the text says so.

```python
    if alerts.alerts:
        text = "\n---\n".join(format_alert(alert) for alert in alerts.alerts)
    else:
        text = f"No active alerts for {state_code}."
```

**5. Return both forms.** Readable text goes in `content`, and the same data as JSON goes in `structured_content`.

```python
    return CallToolResult(
        content=[TextContent(type="text", text=text)],
        structured_content=alerts.model_dump(mode="json"),
    )
```